Every time a new hire joins her architecture software startup, Mei wishes their Claude access would simply be created from Okta without any manual step. Whether Okta can push people into Claude ahead of time depends on the plan. SCIM provisioning, in which Okta automatically provisions the people assigned to the Claude app, is available only on Enterprise plans and eligible Console organizations.

Mei's company is on a Team plan, so she skips the SCIM step when configuring Okta single sign-on (SSO) and uses JIT provisioning instead. With JIT, a person assigned to the Claude app in Okta is provisioned on their first SSO login. The Help Center article "Set up JIT or SCIM provisioning" covers both approaches.